**`behavesAs` on an ID that contains a version**

`behavesAs` tells Claude Desktop on third-party (3P) which Claude model is behind an `inferenceModels` entry, but it can't overrule a version written in the ID. Sessions treat `acme-claude-sonnet-4-6` and `acme-claude-sonnet-4.6` as Claude Sonnet 4.6 whatever `behavesAs` says. (Before Claude Desktop 4.16336.0, the dotted form is treated as Claude Sonnet 4.) For an ID with a Claude model version in it, set `behavesAs` to that same model. For an ID that routes to a different model, use an ID without a version.